Old and new certificate authorities (CAs) sit in separately named Secrets while a Helm-installed Claude Enterprise MCP tunnel switches to another CA that you supply with its key. In every cluster, build a Secret from the new files, choosing an unused name instead of `tunnel-ca`:

```bash
kubectl -n mcp-tunnel create secret generic tunnel-ca \
  --from-file=ca.crt --from-file=ca.key
```

The previous name goes into your records, because going back and final cleanup both use it. Only after recording it do you change the Helm value that selects the CA's Secret, `certificates.caSecret`.